**From incident channel to written postmortem**

An engineering team that has just closed an incident often has the whole story sitting in a chat channel and no write-up yet. Claude Cowork can read that channel and produce the timeline, the root cause, and the action items. The guided walkthrough for this job, estimated at roughly 10 minutes, is on Claude Academy under the title "Draft the incident postmortem."